To print Claude's text and partial JSON as they arrive in a Ruby agent, match events by class: read `text` from an `Anthropic::Streaming::TextEvent` and `partial_json` from an `Anthropic::Streaming::InputJsonEvent`. Those events come from per-turn streams, which the Ruby SDK's beta tool runner hands to the block of `each_streaming`. `CalculateSum` below stands for a tool class you define.

```ruby
runner = client.beta.messages.tool_runner(
  model: Anthropic::Model::CLAUDE_OPUS_5_6,
  max_tokens: 1024,
  tools: [CalculateSum.new],
  messages: [{role: "user", content: "What is 15 + 27?"}]
)

runner.each_streaming do |stream|
  stream.each do |event|
    case event
    when Anthropic::Streaming::TextEvent
      print event.text
    when Anthropic::Streaming::InputJsonEvent
      print event.partial_json
    end
  end
end
```